The README for Hiro's analytics plugin has a setup step that tells each teammate to open `settings.json` and paste in their team's endpoint. People mistype it and then message him for help.

Claude Code plugins can ask for such values directly. The `userConfig` key in `plugin.json` declares values that Claude Code prompts the user for when the plugin is enabled, so nobody edits `settings.json` by hand.

```json
{
  "userConfig": {
    "api_endpoint": {
      "type": "string",
      "title": "API endpoint",
      "description": "Your team's API endpoint"
    }
  }
}
```

Each key under `userConfig` is an identifier built from letters, digits and underscores, and its first character can't be a digit. `api_endpoint` qualifies. Hiro's first ideas, `api-endpoint` and `2nd_endpoint`, do not, because one contains a hyphen and the other begins with a number.